The Windows Meeting SDK authentication guide in the Zoom plugin, a partner-built Claude plugin in Anthropic's `anthropics/knowledge-work-plugins` repository, lists three best practices for JWT (JSON Web Token) authentication. The first is to validate the JWT before using it. The second is to wait for authentication with a timeout while printing progress updates. The third is to clean up the SDK, both when a step fails and when the program succeeds. Each practice has a C++ example function:

```cpp
bool ValidateJWT(const std::wstring& jwt_token);
bool WaitForAuthenticationWithProgress(int timeoutSeconds = 30);
void Cleanup();
```